**`express.json()` and the lazy-authentication gate**

`express.json()` must be mounted on `/mcp` ahead of the handler in an Express MCP server that uses lazy authentication for a Claude connector. The gate, the check that refuses protected tool calls lacking a valid token, reads `req.body`, so it depends on that parsing. Requests the middleware didn't parse should be refused, which the TypeScript example server does with status 415:

```ts
if (req.body === undefined) {
  res.sendStatus(415);
  return;
}
```